"Where do I tell this thing to use Amazon Bedrock, and how do I write the model name there?" A developer at a board game shop has been searching the cloned code of Claude for commerce, the open-source blueprint for shopping and merchant agents, and guessing at settings.

Both answers are in the deployment guide in the repository at https://github.com/anthropics/commerce-agents. For each path, it shows where the platform is selected and which model ID format is expected. The paths are the blueprint's three implementations, on the Messages API, the Claude Agent SDK, and Claude Managed Agents.

For Bedrock, the developer should look up the Messages API path or the Agent SDK path, since those run against Amazon Bedrock as well as the Claude API, Claude Models on Google Cloud (Google managed), Microsoft Foundry, or your own gateway. The Claude Managed Agents path runs on the Claude API.